A finance analyst at a small agency built a reporting plugin, and the owner of their Claude Team plan distributed it to the whole organization. A week later they spot a database password inside one of its files. The owner's first idea is to upload a cleaned copy.

That won't work for an organization plugin in Claude. Every version is kept, so an uploaded fix simply becomes a new version, and members who can see the plugin can still open the older ones and read their files. Reverting to an earlier version deletes nothing either.

The first step is to change the password itself, because people may already hold a copy. The same goes for a leaked key. After that, the only way to get the file out of all versions is to delete the plugin and add it again.